To find out which session thread was terminated, a handler for the Claude API's webhooks (beta) reads `session_thread_id` from the payload's `data`. The session is given separately in `session_id`, next to `organization_id`, `workspace_id` and `id`. The `id` field is deprecated and holds the ID of the resource named by the prefix of the event type, which here is `session`. The event that carries these fields has the type `session.thread_terminated`, and its data object is called `BetaWebhookSessionThreadTerminatedEventData`.